An IT administrator at a mid-sized publisher has been asked by her chief of staff which departments could get role-specific help from Claude without building anything from scratch. She needs a complete list for a meeting.

Anthropic open-sourced 11 plugins in its GitHub repository anthropics/knowledge-work-plugins, and describes them as built and inspired by its own work. A plugin bundles skills, connectors, slash commands and sub-agents for one job function. The 11 are productivity, sales, customer-support, product-management, marketing, legal, finance, data, enterprise-search, bio-research and cowork-plugin-management.

The last of these is for creating new plugins or customizing existing ones, which is useful for departments that the list does not cover. She can install the plugins directly from Claude Cowork, browse the full collection on GitHub, or build her own.